**Q: I'm new to building agents, and someone pointed me to a Legora talk at Code with Claude. What's the main idea, and who gave it?**

The speaker was Jakob Emmerling, a Staff Software Engineer at Legora, and the session is titled "What legal agents inherit from coding agents: lessons from Legora." It is organized around three patterns that shaped Legora's legal-AI agent, each describing how that agent relates to coding agents:

1. What Legora could reuse from coding agents.
2. What Legora had to translate.
3. What Legora had to invent.

Reuse is therefore only one part of the account. The other two patterns cover the things Legora translated and the things it came up with itself. A recording of the session is offered on its Code with Claude page.